One API request carries far more than the line a user has just typed. Packed alongside that message are the system prompt, definitions of the available tools, the user's CLAUDE.md, the history of the conversation so far, and whatever files are in context. The program that gathers these pieces and sends them together when the user presses enter is Claude Code, according to Lydia Hallie's article "Choosing a Claude model and effort level in Claude Code" (July 7, 2026).